Sensitivity label blocking in Claude for Outlook stops Claude from reading an email whose Microsoft Purview label the organization has blocked, but subject lines have an exception. When a user selects several emails, Claude can see the subjects of the selected emails, and that includes the blocked ones. The feature is part of Enterprise plans and applies when the user signs in with an account in the Claude organization.